**Adapting MCP tunnel repair commands to your install**

When a Claude Enterprise MCP tunnel repair gives no instructions for Argo CD, `kubectl apply` or Kustomize, the ones to follow are Helm's. Those Helm commands assume a values file called `values.yaml` and the name `mcp-tunnel`. If your install was given a different install name, put it wherever `mcp-tunnel` appears, in every step and command. For Docker Compose, the place to run commands is the install's deployment directory. A step that states something different overrides these assumptions.